A ride-booking company keeps its web app, driver app and payments service in one large repository. The payments team put agent instructions in `packages/payments/.claude/skills/refunds/SKILL.md`. The agent is unaware of them when a session begins, though it sometimes comes across them once it works in the payments folder.

That pattern matches how Claude Managed Agents handles repository skills, which are skills loaded from a repository mounted with the `github_repository` resource in a cloud sandbox. The scan at session start covers the `.claude/skills` directory at the repository root. A `.claude/skills` directory inside a package subdirectory is not discovered by that scan, although its skills can still surface when the agent reads files under that subtree.

To have the refunds skill discovered from the start, the team moves it to `.claude/skills/refunds/SKILL.md` at the root and begins a new session.